**Origins of the Code of Conduct in anthropics/claude-code-playground**

The GitHub repository anthropics/claude-code-playground is a collection of Claude Code setups, skills and demos maintained by the Anthropic DevRel team, and its README states that it is not an official Anthropic product. The repository's rules for community behavior are kept in a file named CODE_OF_CONDUCT.md, whose closing Attribution part credits two outside works.

The first is the Contributor Covenant. The playground's Code of Conduct is adapted from version 2.1 of the Contributor Covenant, and the file gives the address of that version as https://www.contributor-covenant.org/version/2/1/code_of_conduct.html. The document's own title, "Contributor Covenant Code of Conduct", carries the same name.

Mozilla is the second. Within the Code of Conduct, the Community Impact Guidelines are the rules that community leaders follow when deciding the consequences of a violation. They run through four levels: Correction, Warning, Temporary Ban and Permanent Ban. According to the file, these guidelines "were inspired by" Mozilla's code of conduct enforcement ladder, which it links at https://github.com/mozilla/diversity. The two credits use different wording: the Code of Conduct as a whole is "adapted from" the Contributor Covenant, while the Community Impact Guidelines in particular took their inspiration from Mozilla.

For further reading, the file sends people to two pages on the Contributor Covenant site. Answers to common questions about the code of conduct are in the FAQ at https://www.contributor-covenant.org/faq, and translations are available at https://www.contributor-covenant.org/translations.